**Briefing: what Anthropic asks life sciences leaders to do next**

*Subject:* the closing argument and recommended next steps in Anthropic's Enterprise AI Transformation Guide for Life Sciences.

*The argument.* Anthropic treats the arrival of AI in the industry as settled and the reader's position as open. In the guide's words: "The question isn't whether AI will reshape life sciences. It's whether your organization will lead that change or follow competitors who moved first."

*The adopters it names.* Anthropic says that Claude for Life Sciences is trusted by organizations like Eli Lilly, AbbVie and Sanofi to accelerate scientific discovery. The guide invites readers to learn about that offering and to join organizations already putting Claude to work.

*The access routes.* Three ways of reaching Claude are listed for life sciences organizations:

- Claude for Microsoft 365
- Claude Cowork
- Claude Code

Claude Code appears a second time with a specific recommendation. Anthropic suggests exploring it to accelerate scientific and regulatory engineering workflows.

*The supporting steps.* The guide tells organizations to contact Anthropic's Sales team to discuss use cases and implementation strategy. It also directs them to review enterprise documentation and safety guidelines at docs.anthropic.com and the Trust Center.